"Start with bash, promote to dedicated tools" summarizes how to shape the tool surface (the set of tools Claude can call) of an agent on the Claude API. Bash comes first because it provides breadth. An action graduates to a dedicated tool once the developer needs to gate it, render it, audit it or parallelize it. Sending email, for example, can become a `send_email` tool when it needs user confirmation.